**Q: Which image dimensions does the ad-manager skill list for each placement?**

The ad copy reference in the ad-manager skill, part of Anthropic's Small Business plugin, lists four sizes worth having on hand, organized by placement (where the ad appears):

- Feed, square: 1080 x 1080
- Feed, portrait: 1080 x 1350
- Stories and Reels, TikTok: 1080 x 1920
- Right column and miscellaneous: 1200 x 628

The skill's sample creative brief uses two of these, asking for a square 1080x1080 for feed and 1080x1920 for stories. Of the four, the skill tells Claude to generate the square and the vertical at minimum.